**Q: Two terms keep appearing under Claude's Enterprise Frontier Safeguards: "Safety Cases API" and "for customer traffic." What does each do?**

Both belong to Enterprise Frontier Safeguards, the Messages API feature that gives eligible organizations Zero Data Retention on Claude's most capable models and leaves review of flagged cases to the organization's own team.

The Safety Cases API supports that review. Your own tools can use it to list Safety Cases, read their flagged messages, and send your team's response.

Enterprise Frontier Safeguards for customer traffic extends the offering outward. An approved company can offer the safeguards to its own customers. Two conditions apply: the company must be approved, and the customers must be eligible.